**`maxRetries`: a client setting in the Anthropic Java SDK**

`maxRetries` sets a custom number of retries for Claude API requests, and it is configured on the client in the Anthropic Java SDK. The value given takes the place of the default, which is two retries.

```java
import com.anthropic.client.AnthropicClient;
import com.anthropic.client.okhttp.AnthropicOkHttpClient;

AnthropicClient client = AnthropicOkHttpClient.builder()
    .fromEnv()
    .maxRetries(4)
    .build();
```

The client built here retries eligible errors, such as connection errors, 429 responses and 5xx responses, up to four times.